**Q: I attached our "deny long-term Bedrock tokens" policy to an IAM user last week. Someone then made a long-term API key in the Amazon Bedrock console, and it calls Claude without trouble. Why?**

A policy attached to a single IAM user stops only the tokens that belong to that user. Each time the Amazon Bedrock console generates a long-term bearer token (an Amazon Bedrock API key), it creates a fresh IAM user for it. The new token therefore belongs to a user that your policy was never attached to.

For coverage that includes users created later, attach the same Deny policy as a service control policy (SCP) to a member account in AWS Organizations. There it blocks the long-term tokens of all IAM users in that account.